**Finding the flows and queues of business hours or a closure set**

To see the queues of a closure set in the Zoom Contact Center API, send GET to `/contact_center/closures/{closureSetId}/queues`, named `listClosureSetQueues`; its flows come from `/contact_center/closures/{closureSetId}/flows`, named `listClosureSetFlows`. Business hours have matching GET endpoints. Their queues are at `/contact_center/business_hours/{businessHourId}/queues` (`listBusinessHourQueues`) and their flows at `/contact_center/business_hours/{businessHourId}/flows` (`listBusinessHourFlows`). These paths appear in the Contact Center endpoint inventory of the Zoom plugin for Claude.